**I don't speak Korean. Am I right that I can't use the Melon plugin for Claude in English yet?**

That matches what Melon's Claude marketplace listing says. It states, "The service is currently available in Korean only." The same listing describes a plan for English: "An English version is scheduled to be made available within this year, with an anticipated release in October." Treat October as an anticipated date and not a confirmed launch, since the listing presents the English version as scheduled and not yet released. As of that listing, the Melon plugin's charts, search and personalized music recommendations are offered only in Korean.